An executive assistant has Claude compose replies and propose meeting times, then retypes everything into Outlook and Teams herself. She wonders whether Claude could send the messages and book the meetings. Her employer runs Claude Desktop on third-party inference with a Microsoft 365 connector.

These tasks are write actions: sending mail, managing drafts and calendar events, working with files, and sending Teams messages. Both Microsoft 365 connectors offer them, the remote one hosted by Anthropic and the local one built into the desktop app, so switching connectors is unnecessary. What Claude can do depends on the write scopes approved in Microsoft Entra.

If her company uses the remote connector, the write scopes in question are those on Anthropic's connector app. Her administrator controls write actions for that connector in Microsoft Entra or with the `toolPolicy` setting.